Both Google Cloud offerings of Claude Fable 5.2 turn on fast mode the same way the Claude API does. Whether a Messages API request goes to the Claude API, to Claude Models on Google Cloud (Anthropic managed), or to Claude Models on Google Cloud (Google managed), one identical setting applies. Pricing is handled differently on the Google managed option, where Google Cloud decides what you pay. The setting to include in the request is this one:

```text
speed: "fast"
```